**How do I actually call Wolfram Alpha from my Claude tool function?**

*My queries contain spaces and question marks. What URL should my Python function hit, and how do I keep those characters from mangling it?*

Encode the text first, then put it in the `input` parameter. The Claude Cookbook's Wolfram Alpha recipe (April 3, 2024) does both in `wolfram_alpha_query`, the function behind Claude's tool:

```python
import urllib.parse
import requests

def wolfram_alpha_query(query):
    encoded_query = urllib.parse.quote(query)
    url = (
        f"https://www.wolframalpha.com/api/v1/llm-api?input={encoded_query}&appid={WOLFRAM_APP_ID}"
    )
    response = requests.get(url, timeout=30)
    if response.status_code == 200:
        return response.text
    else:
        return f"Error: {response.status_code}: {response.text}"
```

`urllib.parse.quote(query)` handles the URL encoding. The request is a GET to the Wolfram Alpha LLM API endpoint `/api/v1/llm-api`, it carries your Wolfram Alpha App ID (held in `WOLFRAM_APP_ID`) as `appid`, and it sets `timeout=30`.